**Checking whether automated findings lead to lasting fixes**

Comparing the triage queue against actual pull request history shows what share of a Claude monitoring agent's findings ended up as merged fixes. Counting incidents that recur within the same class shows whether those fixes hold, and the number is expected to drop as fixes contribute new cases to the eval suite. In the AI-native SDLC playbook, these two measures are the lagging indicators of the Stage 6 (Maintain) monitoring loop.